Leila, an ML researcher, was moved off Claude Sonnet 5.5 after one flagged message. She selected Sonnet 5.5 again, retried, and was switched away a second time.

After an automatic model switch, where a flagged request is re-run on another Sonnet model, the model picker lets her return to Claude Sonnet 5.6 or Claude Sonnet 5.5 anytime. The catch is that her original request is still part of the conversation, and the same safeguards may cause Claude to fall back again because of it. Editing the previous message before retrying often helps, so Leila should revise that message and then retry on Sonnet 5.5.

A different outcome is also possible. The fallback model has its own safety systems and may block the request too. In that case the remedy is similar: edit the message and retry.